**Claude's Client ID Metadata Document**

The Client ID Metadata Document (CIMD) is one of three ways Claude can identify itself to an OAuth authorization server when a customer adds a remote MCP server by URL as a custom connector. Anthropic hosts this document for Claude, so neither the customer nor the server's developer has to host it. The two alternatives are Dynamic Client Registration (DCR) and an OAuth client ID that the customer registered with the developer and enters in the dialog.